**Recording a new task (Python Agent SDK)**

A new task needs a short title and a detailed body, given as `subject` and `description`. It may also carry `activeForm`, a present-tense label displayed during progress, and `metadata`, a dict of arbitrary caller data. These fields make up the input of `TaskCreate` in the Claude Agent SDK for Python:

```python
{
    "subject": "Add tests",
    "description": "Write unit tests for the parser module",
    "activeForm": "Adding tests",
}
```

The reply's `task` object holds the assigned `id`, the `subject` and, optionally, the saved `description`. Outside Claude Opus 4.7, Claude Sonnet 4.6, Claude Haiku 4.5 and earlier models, Claude Code v2.1.268 and later requires opting in.